**Allow rules in Claude Agent SDK permission evaluation**

Allow rules are checked at the fifth step, after the permission mode. Claude Code reads them from `allowed_tools` and from settings.json, and approves most calls that match, though there are exceptions. This step also approves calls that need no rule, such as a file read inside the working directories or a read-only Bash command. A Python example, which auto-approves `Read` and `Grep` apart from reads from network paths:

```python
allowed_tools=["Read", "Grep"]
```